The `state` field in a response from the Claude API's Get Compliance Settings endpoint (`GET /v1/organizations/compliance_settings`) is an object with its own `type`, not a plain string. It takes one of two forms. `ComplianceSettingsStateEnabled` means that the Compliance API is enabled for the organization:

```json
{"type": "enabled"}
```

`ComplianceSettingsStateDisabled` means that it is not:

```json
{"type": "disabled"}
```